**Q: We disabled location for web search in our Claude Team Plan settings, so I told my manager that Anthropic no longer infers anything about where we are. Was I right?**

Not quite, so it's worth correcting. On commercial products such as Claude for Work and the Anthropic API, Anthropic still uses IP address and other signals to infer coarse-grained location at the country or region level. It does so for three reasons: to ensure that usage of Claude complies with its terms, to prevent abuse, and to show users the features available in their region.

Anthropic considers this use necessary to protect its users and its business, and it cannot be toggled off. The setting you changed governs only the optional use of location for features like web search. Anthropic's Privacy Policy has more detail.